**If our KMS key policy is wrong, when will we find out? I'd hate to attach the key to a Workspace on Claude Platform on AWS and only discover the mistake afterward.**

You find out at attach time. On Claude Platform on AWS, a customer-managed encryption key (CMEK) set through a Workspace's `external_key_id` field is validated against that Workspace as it is attached. A problem with the key policy is reported as an error on the very request that attaches the key.

One thing to prepare: your organization's own key is validated against the Workspace's `compartment_id`, the identifier of its encryption compartment. When the key policy uses the compartment condition, put that value in the policy before you send the request.